**Surely Claude Fable 5.1 can tell that command output in my app is hidden from the person chatting?**

Don't count on it; tell the model. Otherwise Claude Fable 5.1 might run commands to "show" the user output that your UI collapses or never displays. Each time you send back tool output that the UI hides, follow it with this note:

```text
Only you see that command's output — the user's terminal shows at most a few lines of it. If the user needs to read any of it, put it in your reply.
```

Deliver it as a turn-scoped system message: a `role: "system"` entry in `messages` with `clear_at: "next_user_message"`, which the Claude API clears once a later user message exists. The feature is in beta and needs the `mid-conversation-system-clear-at-2026-08-21` beta header.